The intake summary template of the client-intake skill in Anthropic's claude-for-legal legal-clinic plugin has eleven sections. In order, they are Bottom line; Client's situation (in their words), which records the narrative before legal categorization; Legal issues identified, split into primary issues and cross-practice-area flags; Key facts, a table of fact, source and documentation; Conflict check; Triage; Deadlines to log; Jurisdictional notes; Supervision flags; Verification prompts for the student; and What this summary does NOT do.